**Q: When I resend an MCP `tools/call` with the user's answers, I reuse the original JSON-RPC `id` so the server can match them up, correct?**

No, use a new one. In the Multi Round-Trip Requests (MRTR) pattern of the MCP 2026-07-28 specification, the JSON-RPC `id` MUST be different between the initial request and the retry, because they are independent requests. The initial request is terminated once the server answers it with an `InputRequiredResult`, the result asking for more input.

For example, the first `tools/call` has id 1, the retry has id 2, and the final `CallToolResult` comes back with id 2. The server doesn't need the old `id`: any context it needs travels in `requestState`, which the client echoes back. The same rule holds for `prompts/get` and `resources/read`.